**The approve endpoint for spend limit increase requests (Claude Enterprise Admin API)**

`POST /v1/organizations/spend_limit_increase_requests/{spend_limit_increase_request_id}/approve` belongs to the Claude Enterprise Admin API, which is in public beta for Enterprise organizations with usage credits enabled. It approves a member's pending request for a higher spend limit, meaning the cap on that member's usage credit spending over a recurring period. The call does two things: it writes a per-user spend limit at the `amount` the admin supplies, and it moves the request to status `approved`. The Admin API key passed in `x-api-key` must have the `write:spend_limits` scope.